For a phonics sort, a kindergarten teacher wants students to see one finished example and then fill in the rest themselves. Her teammate, planning a science check, wants each row pre-labeled with an object and the other cells left empty.

Both needs are met by the `fill_table` block in `lesson.json`, the content file of the `k12-lesson-plan-creation` skill (anthropics/k12-teacher-skills). It is an organizer students write into, such as an observation log, comparison grid or evidence collector. Given as a count, `rows` produces blank rows. Given as a list, it mixes filled and blank rows:

```json
{"type": "fill_table", "headers": ["Short", "Long"], "rows": [["cap","cape"], [], []]}
```

That shows a worked first row, then write-in space. The teammate's version uses `[["Shell", "", ""]]`, a labeled row with blank cells. In that case the instruction line above the table should say what goes in the blank: a ✓, yes/no, or a word.